**I wanted a live "here's what Claude is thinking" panel. On Claude Sonnet 5.6 it stays empty and then fills in late. What's going on?**

That is how streaming works on Claude Sonnet 5.6 and Claude Opus 5.6 in the Claude Messages API. On these two models, thinking summaries don't stream while Claude thinks. A `thinking` block's summary, if the block gets one at all, arrives after its thinking ends, so your panel can't update in real time and some blocks might have nothing to show. In the meantime, treat `thinking_delta` events with an empty `thinking` string as progress. Counting them as activity keeps your client from timing out while it waits.